The memory tool lets Claude 4 and later models on the Claude API act on files in a memory directory in four ways: create, read, update and delete. None of these actions is carried out by Claude itself. The tool is client-side, meaning that Claude sends a request for an operation and the developer's application performs it against its own storage, then reports the outcome in a `tool_result` block.